**Worked example: what an enrolled team shares under the Development Partner Program**

A software company uses Anthropic's commercial products and is enrolled in the Development Partner Program, the optional arrangement in which an organization shares its Claude Code sessions with Anthropic. Three of its people use Claude on the same day.

*Priya refactors a module in Claude Code through the first-party Claude API.* The input and output tokens of her session are provided to Anthropic. This is the only kind of data that the program covers.

*Marcus drafts a memo in one of the Claude apps.* His conversation is not shared under the program, because its data sharing doesn't apply to the Claude apps on commercial products.

*Lena's support tool calls the Claude API to summarize tickets.* Those calls are unrelated to Claude Code, so they fall outside the program too.

Priya's session is covered because the setting applies to every member of the organization. All members, including Priya, Marcus and Lena, are informed that the organization has enrolled.

Once received, Priya's session data is stored securely for up to two years. If it is used for model training, it is not associated with other customer information. Sessions like hers help Anthropic improve its models based on actual developer workflows, strengthen Claude's coding capabilities for all users, and advance the field of AI-assisted coding.